The vendor-agreement-review skill belongs to the commercial-legal plugin in Anthropic's claude-for-legal GitHub repository, and it checks an inbound vendor agreement against a legal team's own playbook of contract positions. It can deliver its results in three output formats. The full review memo is the default. A Slack-sized summary condenses the result for a chat channel. A redline document, which marks up the contract with the proposed changes, is produced only when the user asks for one.